The **Tools and access** tab is part of the Claude Tag Configure page, the claude.ai page for one Slack channel. It shows the channel's resolved connections and any allowed domains. Members can view those two lists but can't change them from this tab. The tab also has a **Plugins** card that lists the channel's plugins, and members can add plugins through it unless an admin has restricted editing to admins.